**Cross-page consistency in MCP pagination**

Cross-page consistency, the assurance that all pages of a list reflect the same state of the data, is not guaranteed by the Model Context Protocol (MCP). The 2026-07-28 specification treats each page of a paginated list result as its own cacheable response. Should the underlying data change between one page fetch and the next, a client may see duplicates, where an item appears more than once, or gaps, where an item is missing from the combined list.